**How fast does access end when we stop an agent through Keycloak? I'd assumed instantly. Self-hosted Claude Managed Agents, one MCP server.**

Not always instantly. To stop an agent, the Keycloak administrator disables each user that the deployment's operator names. Every agent and subagent has its own user in the realm. A token that Keycloak has already issued can work for 5 more minutes. The exception is an MCP server that introspects the token each time, where that window doesn't apply. Introspection needs a second client in the realm, with **Client authentication** on and **Standard Token Exchange** off, and each client scope needs a second **Audience** mapper with that client in **Included Client Audience**.